The On-Call Kit's deploy-rollout triage reference has advice for evidence that says something impossible, such as "the merged fix isn't in the file". If that evidence was read through a cache, a contents API or a search tool, the reference says to suspect the measuring instrument before the system. It gives two reasons: caches serve stale reads, and some search tools silently skip files they mis-detect as binary. The recommended steps are to pin reads to a commit SHA and to re-run the search with detection quirks ruled out.